When one Claude Code settings file approves all project `.mcp.json` servers and another says not to, the outcome depends on whether you have trusted the folder. Once the folder is trusted, precedence counts, so the higher-ranked file's `false` beats the lower file's `true`. Before it is trusted, a single `true` in any honored file approves all the project's MCP servers. The key that follows these two rules is `enableAllProjectMcpServers`.